**Edits that break the shortcut to the fallback model**

Adding a tool, rewriting the system prompt, altering the first messages or naming a different model all produce a request that no longer matches the conversation that fell back. Sending it from a second workspace has the same effect. A request that continues a message thread was never eligible, and it can't set up the shortcut for later turns either. These are the match, scope and thread rules of sticky routing in the Claude API's server-side fallback beta.